Where should the secret go when a Claude OpenTelemetry destination has to authenticate with your observability platform? Only in a header value. The Claude API sends the configured headers, such as the platform's API key header, along with every request it makes to that endpoint. Be aware that the Claude Console won't reveal the values after the destination has been saved. The form field for entering them is **Request headers**.